A married couple who both volunteer on the Model Context Protocol (MCP) are planning seven months of travel without laptops. Ines is a Member with triage rights, and Jonas is a Maintainer who merges changes in his area. They want to know what happens to their standing.

The inactivity rules of SEP-2148, the MCP Contributor Ladder (a Final process proposal created 2026-01-15), treat them differently. A Member with no contributions for 3 months may be moved to emeritus status, the standing for inactive role holders. Ines would return through a simplified re-familiarization process.

A Maintainer with no contributions for 6 months may be moved to emeritus status following review by Core Maintainers. If that happens to Jonas, his merge rights are revoked at the transition, and coming back requires completing security and governance onboarding again. In both cases the move is possible, not automatic.